A vice president at a buyout firm must tell his managing director what a proposed acquisition earns under the team's central assumptions, and where that gain comes from.

Step 2 of the returns-analysis skill, in Anthropic's anthropics/financial-services repository, covers both questions. It has Claude calculate nine base case metrics: entry EV (enterprise value), equity invested, exit EBITDA, exit EV, net debt at exit, exit equity value, MOIC (multiple on invested capital), IRR (internal rate of return) and cash-on-cash.

The same step shows a returns waterfall, which breaks the result into four parts: the EBITDA growth contribution, the multiple expansion or contraction contribution, the debt paydown contribution, and the drag from fees and expenses. The metrics give the director the headline numbers, and the waterfall shows how much depends on growing earnings, on selling at a different multiple, or on repaying debt.